**Why does Claude Haiku 5.5 reject the `fallbacks` parameter?**

*We send the same fallback list with every Claude API request. The Haiku 5.5 calls fail with a 400.*

Claude Haiku 5.5 has no fallback models, so there is nothing valid to list for it. Server-side fallback (beta `server-side-fallback-2026-07-01`) retries a refused request on another model. When a request lists fallback models for a model that has none, the API returns this `invalid_request_error`, with the model name filled in:

```text
'{model}' does not support the `fallbacks` parameter.
```

Drop `fallbacks` from requests to Claude Haiku 5.5 and any other model without fallback models. If you want a second attempt after a refusal, do the retry in your client.